**Plan review: comments on a draft Linked billing rollout**

A team building on Claude Platform OAuth (beta) submitted this plan for Linked billing, which lets customers pay for a product's Claude usage through their own Claude organization:

1. Publish the OAuth app.
2. Ask any engineer at a pilot customer to approve it.
3. Store the code that the browser brings back and treat it as the lasting credential.
4. Replace the identity provider if it isn't a well-known one.

**Step 1 is out of order.** Publishing comes last. Set up the app, link and bill a test customer, and only then test and publish. Before the app is live, linking is restricted to its test users, so add the pilot customer's approver as a test user before attempting the link.

**Step 2 names the wrong person.** The approver needs the Admin or Billing role in the customer's Claude organization. An engineer who holds neither is unable to approve the app.

**Step 3 misreads the code.** What `auth.claude.com` sends back through the browser redirect is a one-time code. The back end trades it at `auth.claude.com` for the connection's ID and OAuth tokens, where the connection is the tie between the customer's organization and the app. Once that exchange is done, Anthropic can bill the customer's organization for requests the back end makes on its behalf.

**Step 4 is unnecessary if the provider is an OpenID Connect issuer.** The back end can authenticate to `auth.claude.com` with an identity provider token through Workload Identity Federation, which works with any OpenID Connect issuer.

**One addition.** Record in the plan that endpoints, parameters, and behavior can change during the beta, and that the service might not be suitable for production use.